Issue tracking and documentation paths are configured in a single setup step before a developer starts using the skills in the Claude marketplace plugin Matt Pocock's Skills. The step is done per repo and only once for each, so a developer working in two repos would perform it in both. The command that carries it out is:

```
/setup-matt-pocock-skills
```